**Pacing requests when reading Claude Academy enrollments**

Send requests for Claude Academy enrollments one after another rather than in parallel. Two rate limits apply to `GET /v1/organizations/academy/enrollments`: the Admin API's limit and a separate one for this endpoint. When an organization makes too many calls, the endpoint responds with HTTP 429. Before retrying, pause for as many seconds as the response states in its `retry-after` header.